Where does the AWS region go? A C# developer adding repair-ticket summaries to an elevator-maintenance app sees no region argument on the Claude Bedrock client and has started hard-coding URLs.

In Anthropic's C# SDK, `AnthropicBedrockClient` (namespace `Anthropic.Bedrock`) is built from `AnthropicBedrockCredentialsHelper.FromEnv()`, and those default credentials read the region from the `AWS_REGION` environment variable. A `?? throw` handles missing credentials. For Claude Opus 4.6 on the US regional endpoint of `bedrock-runtime`, set `AWS_REGION` to a covered region such as `us-west-2` and use the `us.` prefix:

```csharp
using Anthropic.Bedrock;
using Anthropic.Models.Messages;

AnthropicBedrockClient client = new(
    await AnthropicBedrockCredentialsHelper.FromEnv()
    ?? throw new InvalidOperationException("AWS credentials not configured.")
);

var response = await client.Messages.Create(new MessageCreateParams
{
    Model = "us.anthropic.claude-opus-4-6-v1",
    MaxTokens = 256,
    Messages = [new() { Role = Role.User, Content = "Summarize: car 2 door sensor fault" }],
});
```

Pin the SDK to the last major version before API version `2026-10-21`, since models numbered 4.6 or lower can return a 400 error on Bedrock when sent that version.